**Is customer billing ready for production?**

It might not be. A team planning to charge Claude API requests to customers' Claude organizations with Linked billing (beta) is building on prerelease software, where endpoints, parameters and behavior may be different later in the beta. The software is provided under the Service Specific Terms and under the team's agreement with Anthropic, such as the Commercial Terms of Service. The name for this status is Beta Service, and it applies to Claude Platform OAuth.